A paid CData JDBC driver and a local `stdio` transport are the requirements of a CData community MCP server that could offer a Tier 2 route into Epicor Kinetic, provided it is first assessed with the Tier 2 checklist. Kinetic's written rating remains Tier 3, through its REST API. The same tier and API style apply to Plex (ERP plus MES), where being cloud-native generally keeps the work simple. The `custom-connector` skill of Claude for Manufacturing keeps these entries in `known-systems.md`.